**New here, and curious: does Anthropic's policy on government data requests only protect its customers, or are end users included too?**

Both groups are included. Anthropic's policy on government requests for information names customers as well as end users of its services. For either group, Anthropic does not disclose information to a government except in accordance with valid legal process, such as a validly issued subpoena or warrant. The emergency exception also applies to both: Anthropic will make an exception if it believes an emergency may result in imminent physical harm or death and that sharing the information without delay may avert it.